**Coloring non-text shapes in Anthropic's style**

Shapes that are not text receive accent colors in a repeating cycle of orange, blue and green when Anthropic's branding is applied. The hex values are `#d97757` for Orange, `#6a9bcc` for Blue and `#788c5d` for Green, ranked as primary, secondary and tertiary accents respectively. Both the values and the cycling rule belong to the `brand-guidelines` skill, custom instructions for Claude published in Anthropic's article "How to create Skills" (November 19, 2025).